Disabling one web tool of a Claude Managed Agents agent does not configure the other. A reviewer checking PHP code (SDK 1.0.0 or later) for an agent meant to stay off the web should look for two separate `configs` items, both set to `enabled: false`. The item for `web_search` is a `BetaManagedAgentsWebSearchToolConfigParams`, and the item for `web_fetch` is a `BetaManagedAgentsWebFetchToolConfigParams`, both from `Anthropic\Beta\Agents`.

```php
BetaManagedAgentsAgentToolset20260401Params::with(
    defaultConfig: BetaManagedAgentsAgentToolsetDefaultConfigParams::with(
        permissionPolicy: BetaManagedAgentsAutoPolicy::with(),
    ),
    configs: [
        BetaManagedAgentsWebFetchToolConfigParams::with(enabled: false),
        BetaManagedAgentsWebSearchToolConfigParams::with(enabled: false),
    ],
);
```

The `auto` policy here can pause calls; the event loop answers `deny` when unattended and never `allow` to all.